Troubleshooting for Resumable Messages addresses two problems: continuing a turn that has no token, and fixing a request that fails. Resumable Messages is the Claude API beta (header `resumption-2026-10-08`) that resumes a paused turn with the token in `stop_details.resumption`. The first problem applies when `stop_reason` is `model_context_window_exceeded`, or when it is `max_tokens`, `server_timeout` or `pause_turn` and the resumption type is something other than `available`, such as `unavailable`. An absent token therefore does not have to be the end of the turn.